**Q: We keep our AWS config files in a different folder, not `~/.aws`. Must we move them before Claude Desktop can use a Bedrock profile?**

Leave them where they are. In Claude Desktop on 3P (third-party inference) with Amazon Bedrock, set `inferenceBedrockAwsDir` to the directory that contains your AWS configuration files whenever they are not at the default location. The value is the containing directory, not an individual file. For a named profile, the usual config file is `~/.aws/config` on macOS and Linux or `%USERPROFILE%\.aws\config` on Windows. In the in-app configuration window, the **AWS config directory** field appears for the named-profile approach and needs a value only if the directory isn't `~/.aws`.